**I requested claude-fable-5 but the response says Opus 4.8. Bug?**

*I thought the `model` field in a Claude API response just echoes back whatever I asked for.*

Not a bug. The response's `model` field names the model that actually produced the answer, which isn't always the one you requested. If you have fallback configured and Claude Fable 5's safety classifiers blocked the turn, Opus 4.8 served it instead, and the response reports Opus 4.8.

For example, with the Anthropic Python SDK, where `client` has the refusal-fallback middleware installed and `state` is a `BetaFallbackState`:

```python
with state:
    message = client.beta.messages.create(
        model="claude-fable-5",
        max_tokens=1024,
        messages=[{"role": "user", "content": "Hello, Claude"}],
    )
print(message.model)  # reports Opus 4.8 if the fallback served this turn
```